# Reviewer checklist: landing an MCP deprecation in the draft specification

Use this list when reviewing the specification changes that follow a Model Context Protocol (MCP) deprecation SEP reaching Final. It reflects SEP-2596, the Final lifecycle policy created on 2026-04-17.

**Are the edits in the right place?** They belong in the draft specification, under `schema/draft/` and `docs/specification/draft/`. At this point the deprecation is scheduled and nothing more. The feature enters the Deprecated state later, when the revision containing these edits is released as Current.

**Are all four artifacts present?**

- [ ] The feature's entry in `schema.ts` has a `@deprecated` JSDoc tag that references the deprecation SEP and the revision in which the deprecation takes effect.
- [ ] The feature's specification prose has a deprecation notice giving those same two references.
- [ ] That revision's `changelog.mdx` has an entry for the feature.
- [ ] The deprecated registry, the single page listing currently Deprecated features, has a new row with the deprecation SEP, the revision, the migration path, and the earliest removal.

**Is the changelog entry under the right heading?** It goes under "Deprecated". SEP-2596 added "Deprecated" and "Removed" as standing headings next to the Major, Minor and Other groupings that the changelog already had. Ask for a move if the entry was filed under one of the older three.

**Was the registry edited in the right direction?** A deprecation adds a row to `deprecated.mdx`. A later removal relocates the row to the Removed section of that same page and links it to the changelog entry. Reject a removal change that simply deletes the row, because the page doubles as the historical record of retired features.